**Bug ticket, closed as working as designed: intermittent 400s from a Claude Managed Agents approval bot**

**Reported:** Our bot posts a `user.tool_confirmation` event for every tool call that fails to run. Since we moved to the `auto` permission policy, where the server evaluates each call, some confirmations return 400.

**Analysis:** The bot treats two different situations as one.

*Paused calls.* When the server reaches no determination, the call waits exactly as under `always_ask`, and its event has `evaluated_permission` set to `"ask"`. These are the only events that accept a confirmation. The bot is still needed for them, since `auto` does not remove approvals. It should send `tool_use_id` (the `sevt_...` event ID), a `result` of `"allow"` or `"deny"`, and optionally a `deny_message` on a deny:

```json
{ "type": "user.tool_confirmation", "tool_use_id": "sevt_def456", "result": "deny", "deny_message": "Read .env.example instead" }
```

The agent receives that message as the rejected tool result and can adjust its approach.

*Server-denied calls.* When the server evaluates a call as high-risk, the tool does not run and the client cannot override the decision. The agent instead receives the error result `Permission to use {tool_name} has been denied.` with `is_error: true`. The session does not pause or end, so nothing is waiting for an answer. The 400s came from confirmations aimed at these events.

**Resolution:** Confirm only events whose `evaluated_permission` is `"ask"`, and log server denials without replying.

**Follow-up:** The bot currently wakes on `session.status_idle`. With async tools, only the call that asks for confirmation waits and that event might not come, so the trigger needs to change before the team adopts them.